**Selecting which organization webhook Terraform reads**

One value is mandatory when a Terraform configuration refers to an Anthropic organization webhook endpoint through the data source: the endpoint's ID, given as a String. No other argument is required, since `betas` is optional and the remaining fields are read-only. In the public beta Anthropic Terraform provider, the data source is `anthropic_beta_organization_webhook` and the argument that carries the ID is named `webhook_endpoint_id`.